Some Claude models leave the handling of a declined request to the calling application. With such a model, no server-side fallback moves the refused request to another model, so a developer who wants a second attempt writes code that checks for `stop_reason: "refusal"` on the Claude API response and resends the request elsewhere. Claude Haiku 5.5 (`claude-haiku-5-5`) is a model in this position, because it lacks server-side fallback.